**Should my nightly job re-download every plugin in case something changed?**

*We mirror our Claude Enterprise plugins locally, and right now the job pulls every archive each night to be safe.*

Repeating those downloads gains you nothing. In the Plugins API, a version's files never change, so a copy you already hold stays current. Every download also counts toward the limit on read requests. Fetch each version one time.

To discover what you are missing, watch two fields on the plugin: `served_version_id`, the version members are served, and `latest_version_id`, the newest one. When either holds an ID you have not seen, list the versions with `GET /v1/organizations/plugins/{plugin_id}/versions`. Then download only the versions absent from your mirror through `GET /v1/organizations/plugins/{plugin_id}/versions/{version}/content`. Both calls need the `read:plugins` scope.